The nightly test suite of a board-game rules assistant creates a throwaway setup, runs an agent in it and tries to remove the setup afterwards. The removal does not go through, and leftovers pile up.

In Claude Managed Agents, that setup is an environment, and each run of the agent is a session that references the environment by ID. An environment can be deleted only if no sessions reference it, so the first thing to check is whether the test's session still exists. The Java SDK has a delete call for each object, under the `beta()` namespace:

```java
client.beta().sessions().delete(session.id());
client.beta().environments().delete(environment.id());
```

When sessions must keep using an environment, `client.beta().environments().archive(environment.id())` is the alternative: it makes the environment read-only while existing sessions continue.